**System prompt gets re-cached whenever compaction fires**

*Q: My system prompt never changes, so I assumed it stays cached no matter what. But each time the Claude API auto-summarizes my conversation, it seems to get written again. Why?*

An unchanged system prompt isn't enough to keep it cached here. With threshold compaction (the beta `compact_20260112` edit on the Messages API, which summarizes older context at a token threshold), the summary is new content, and it has to be written to the prompt cache. If you have no additional cache breakpoints, that also invalidates the cached system prompt, so it gets re-cached along with the summary.

To avoid this, place a `cache_control` breakpoint at the end of the system prompt. The system prompt is then cached separately from the conversation and remains valid through compaction.